Four channel leads at a meal-kit company each make their own launch pieces in Claude, and the results arrive in four different formats. Their director, Renée, wrote a how-to memo, but everyone edits their copy of it.

Sharing a skill addresses both problems. A skill in Claude packages one person's process, so teammates can run it on their own launch work and get results in the same format. A shared skill is view-only, which means the channel leads run the process as Renée wrote it.

Sharing is available on Team and Enterprise plans, unless skill sharing is off for the organization. Renée can share her launch design skill with the four leads by name, or publish it to the organization if her admin allows that. Each person she shares it with turns it on before the first use.